**Q: We rolled out Claude Code managed settings to some laptops earlier, and now those machines don't seem to pick up anything from the Enterprise Admin Console. What's going on?**

That matches a limit Anthropic described when it added Claude Code to the Enterprise Admin Console in beta on November 20, 2026. Normally, a developer signs in to the organization and Claude Code applies the console's settings as managed settings. When a computer already has any Claude Code managed setting, however, Claude Code on that machine ignores the console unless those existing settings name your organization. Check whether the managed settings on the affected laptops name it.